**Listing which runners each Claude Tag level uses**

An inventory of where Claude Tag sessions run can include levels whose self-hosted runners are reserved for some members. The Claude Tag API (beta; Claude Enterprise organizations only) reports those pools in reads in the usual form. If the tool later sends the value back to the channel or workspace that stores it, the environment stays as it was. The value is the restricted pool's `ccpool_` ID, held in the `environment_id` setting.